Two kinds of stream object exist in the `anthropic` Python SDK 1.x, and each has its own class for type tests. A raw stream is what `create(stream=True)` returns, and `anthropic.Stream` is correct for that case alone. An object obtained through the helper `client.messages.stream()` is a different type, and testing it against `Stream` gives `False`. Code that asks "did this come from the helper?" should import from `anthropic.lib.streaming` and compare against `MessageStream`, or against `AsyncMessageStream` in async code.